`client.messages.create()` is the core function of the Anthropic Python SDK for making API requests to Claude, where `client` is an `Anthropic()` instance. It requires three parameters. `model` is the name of the Claude model to use, `max_tokens` is a limit on the length of the response, and `messages` is the conversation history sent to Claude.

```python
from anthropic import Anthropic

client = Anthropic()

message = client.messages.create(
    model="claude-haiku-4-5",
    max_tokens=1000,
    messages=[{"role": "user", "content": "What is quantum computing?"}]
)
```